**Q: Still learning how AWS permissions map to API routes. On Claude Platform on AWS, is there a separate action for listing the credentials in a vault?**

There isn't one; that call belongs to `GetVault`. Claude Platform on AWS maps each API route to an AWS IAM action prefixed `aws-external-anthropic`, and vault reads are split between two actions. `ListVaults` covers `GET /v1/vaults`, the list of vaults. `GetVault` covers three routes:

```text
GET /v1/vaults/{id}
GET /v1/vaults/{id}/credentials
GET /v1/vaults/{id}/credentials/{id}
```

Those read one vault, list its credentials and read one credential. The secret fields of a credential are write-only, so `GetVault` never returns them.